Asked to review a change in a mounted GitHub repository that has a `code-review` skill, an agent in the Claude Managed Agents beta already knows what the skill is called, how it is described, and where it sits in the sandbox. It received those three details at session start for each skill found in the root `.claude/skills` directory. Because the task matches, the agent goes on to read the skill's `SKILL.md`, along with any bundled scripts and resources. This needs a cloud sandbox and an enabled `read` tool.